**Which scopes does it take to set a Claude Enterprise member to `managed`?**

*My Enterprise Admin API key has `write:members`. That's the scope for changing roles, so it should be all I need to switch someone to `managed`, shouldn't it?*

It covers only part of the requirement. Giving someone the `managed` role through the Admin API takes `write:rbac_groups` as well as `write:members`.

The reason lies in what the role means. A `managed` member of a Claude Enterprise organization receives permissions from the custom roles attached to the groups they belong to, so the group write scope is involved. Setting the standard `user` role with `POST /v1/organizations/users/{user_id}` needs just `write:members`. If your script assigns `managed`, whether on a role update or when creating an invite, run it with a key that holds both scopes.